**Our finance person has the `billing` role in Claude Console. That means she can also rotate API keys, right? Roles stack upward?**

They don't stack that way. In a Claude Console organization, `billing` covers the playground and billing details, while managing API keys belongs to `developer`. Only `admin` combines everything. The five organization-level roles are:

| Role | What it allows |
| --- | --- |
| `user` | Playground |
| `claude_code_user` | Playground and Claude Code |
| `developer` | Playground and managing API keys |
| `billing` | Playground and managing billing details |
| `admin` | All of the above, plus managing users |

This table holds for Claude Console organizations only. A Claude Enterprise organization uses a different set of roles, which includes owners and a primary owner.